**For learning purposes I want to watch which event types Claude emits during a stream. What's the barest way to log them in Python?**

Pass `stream=True` to `messages.create` and loop over the result. The Anthropic Python SDK streams over Server-Sent Events (SSE) and hands you each event:

```python
from anthropic import Anthropic

client = Anthropic()

stream = client.messages.create(
    max_tokens=1024,
    messages=[{"role": "user", "content": "Hello, Claude"}],
    model="claude-opus-5-6",
    stream=True,
)
for event in stream:
    print(event.type)
```

The async client, `AsyncAnthropic`, offers the same interface. Inside a coroutine, write `stream = await client.messages.create(..., stream=True)` and iterate with `async for event in stream:`.